**I heard that on current Microsoft 365 for Windows there's nothing to enable before inspecting the Claude Office add-in. True?**

True for WebView2, the Chromium engine that current Microsoft 365 on Windows 10/11 uses when the WebView2 runtime is present. The claude-for-msft-365-install plugin's debug command says to right-click inside the task pane and choose **Inspect**, with no gates to open beforehand. If the right-click menu doesn't show Inspect, install **Microsoft Edge DevTools Preview** from the Microsoft Store. That tool lists every attachable WebView2 target, Office add-ins included. Launch it, find the add-in's URL in the target list, and click it to attach.